**`thread.params`**

`thread.params` contains an SDK message thread helper's fields together with the full conversation. Handing it to the method that creates a helper starts a new thread, for example one with another `system` prompt. Request options are not part of the params in any SDK except Ruby, so supply them again. The helper serves message threads, a Claude API beta (`message-threads-2026-08-12`) that keeps a conversation on the server between turns.

```
Python, TypeScript, Ruby  thread.params
C#, Go                    thread.Params
Java                      thread.params()
PHP                       $thread->params()
```